Before her company had an official integration, Farah wired up her own MCP server in Claude Desktop and named it `acme_tools`. IT later rolled out a server called `Acme-Tools`, and now hers won't turn on even though the spelling differs.

A change to `managedMcpServers`, the key in which an organization lists its MCP servers, explains it. From Claude Desktop v6.28899.2 (2026-11-19), a person's MCP server from `claude_desktop_config.json` or from an extension stayed off if its name matches a server listed in `managedMcpServers` or in an organization plugin. The match doesn't have to be exact. A similar name counts, such as `Acme-Tools` and `acme_tools`, or `acme` and `acme (prod)`.

Changing capital letters, swapping a hyphen for an underscore or adding a suffix in brackets therefore won't bring Farah's server back. Administrators choosing names for managed servers should expect similarly named personal servers to stay off.